**Path C: self-hosted MongoDB MCP server for Claude Managed Agents**

Path C connects MongoDB to a Claude Managed Agent through MCP, the Model Context Protocol. You host the official MongoDB MCP server yourself behind HTTPS and register it with the agent as an `mcp_toolset`, using the standard Managed Agents MCP and vault wiring. The agent can then query the full MongoDB surface, including `find`, `aggregate` and `$vectorSearch`, instead of being held to a fixed set of queries. The cost is that you have to run a server. Path C appears in the Claude Cookbook's MongoDB Atlas fraud-review recipe as an alternative to the default host-side custom tool.